**Upgraded the SDK, Admin API fields vanished, no errors**

*After bumping our Anthropic SDK, some values in our org audit script are simply missing. Surely the API would throw if something was removed?*

It doesn't in this case. Newer SDK and `ant` CLI releases send API version `2026-10-21` by default, and on that version several Admin API responses leave out old fields with no error to tell you. Update the script to read the replacements:

| Responses | Old | New |
| --- | --- | --- |
| RBAC groups | `roles` | `role_ids` |
| RBAC group members | `group_id` | `rbac_group_id` |
| RBAC roles | `name` | `display_name` |
| Organization and workspace rate limits | `group_type` | `group.type` |
| API keys | `workspace_id` | `scope` (values differ) |
| Claude Enterprise Analytics per-user usage and cost reports | `actor.email` | `actor.email_address` |
| Claude Enterprise Analytics activity summaries | `summaries` | `data` |